**Validation of `external_key_id` on Claude Platform on AWS**

`external_key_id` in the beta Update Workspace method (`POST /v1/organizations/workspaces/{workspace_id}`) attaches a customer-managed encryption key (CMEK) to a Workspace. On Claude Platform on AWS, the key is validated against that Workspace at the moment it is attached. If the key's policy has a problem, the Update Workspace request itself reports it as an error.